**Mixing threaded calls with ZDR eligible features**

Consider an application on Claude Platform that already uses several features eligible for zero data retention (ZDR) and then adds a long-running agent whose conversation the server keeps between turns. The developer's use of those existing features is unaffected by the addition. The agent's own mechanism is different: it relies on the `thread` parameter of `/v1/messages`, known as message threads, and this beta feature is itself not ZDR eligible. The two statements hold at the same time.